Amazon Bedrock enables Praxis AI to secure user privacy and institutional intellectual property (IP) in secure instance "vaults," according to Anthropic's case study on the company. The case study also lists enterprise-grade controls: secure API authentication, SSO (single sign-on) authorization and protected data processing. Praxis CEO David James Clarke IV said that all student identity information is anonymized and that all institutional IP is protected, including the content used for retrieval-augmented generation.